Last week the trial request to a seed supplier's prompt-review server passed. Today the developer reopens the same dialog box, runs it again, and her server rejects the call for missing credentials.

The cause lies in how **Test connection** works in Inference hooks, the Claude Enterprise feature that holds prompts and tool calls for an AI security server's verdict. Claude sends a synthetic test prompt to the URL and headers currently in the form, not to the saved values. She must re-enter any stored header values before testing.

A successful test reports whether her server returned allow or deny for the test prompt, which exposes a deny-everything default before enforcement begins. It also shows the round-trip time that Anthropic measured. That figure covers the one test request on a new connection, with the connection handshake included.